**Status of Anthropic's child safety guidance, and its logging suggestion**

Anthropic's child safety guidance for developers is provided for informational purposes only. It does not constitute legal advice, nor is it an endorsement by Anthropic, and developers should consult their own legal counsel about their specific obligations. One of its suggestions concerns logging: developers on Anthropic's API are invited to consider incorporating it as they build a child safety program, for the purposes of transparency reporting.